Before writing any code, a developer at an engineering consultancy wants to know whether the firm's monitoring tool can read Claude security sign-offs and control results at all.

That data comes from Security posture, the claude.ai page that rates settings against Anthropic's recommended controls, through the Compliance API. Three conditions apply:

1. The organization is on Claude Enterprise.
2. Security posture is available to it.
3. Its parent organization has the Compliance API enabled.

When all three hold, the Activity Feed records attestation (sign-off) activities for the organization, and the Security posture endpoint returns its results. The endpoint still returns 404 if the page is turned off, and for some organizations regardless.

The tool also needs a Compliance Access Key with the matching scope: `read:compliance_activities` or `read:org_audit` for the feed, and `read:compliance_org_data` or `read:org_audit` for the endpoint.